The Zoom plugin's iOS Meeting SDK versioning reference, part of a partner-built Claude plugin in Anthropic's knowledge-work-plugins repository, names two checks for SDK upgrades. The first is to re-verify that category and protocol methods are still available after moving to a new release. The second is to re-test the background and audio interruption flows, and the reference says to do this on every upgrade.